**Amazon Bedrock data retention setting and Claude Opus 5.6 in Claude Code**

The Amazon Bedrock data retention setting of an AWS account determines what happens when Claude Code calls Claude Opus 5.6. With retention already on, for example because the account uses Claude Fable, prompts and responses are retained from the point Claude Code starts using Opus 5.6. With retention off, and no confirmation from Anthropic or AWS that the account can use the model with zero data retention, Amazon Bedrock rejects the requests.